**Design note: where Claude Tenant Restrictions are enforced**

Tenant Restrictions, offered to Enterprise plans and Console organizations, divide the work between the customer's proxy and Anthropic. The proxy's part is to inject an HTTP header, named `anthropic-allowed-org-ids`, into requests going to Claude. Anthropic's part is to validate that header and block access from every organization that the header does not list.

Because the allowlist travels with the request, the same header serves each supported way of authenticating. Browser sessions on claude.ai are covered, as is desktop and app access. Programmatic traffic is covered too, whether it authenticates with an API key or with an OAuth token.

The capability asked of the proxy platform is header injection, and each vendor exposes it under its own name. Zscaler ZIA uses Cloud App Control policies, and Netskope uses Header Insertion rules. Palo Alto Prisma Access handles it in SaaS App Management, while Cato Networks has a Tenant Restriction policy. In Cloudflare Zero Trust / Gateway, an HTTP policy adds custom request headers. Island performs header injection in Island Enterprise Browser, Island Extension and Secure Web Gateway. A company that runs none of these products can use a generic HTTPS proxy, provided that it can inject headers. On any platform, TLS inspection is required.